**New laptop, first time adding a plugin marketplace over SSH in Claude Code, and it says `SSH host key is not in your known_hosts file`. Shouldn't it just accept the key by itself?**

No, it refuses on purpose. Claude Code clones marketplaces (the catalogs it installs plugins from) with `StrictHostKeyChecking=yes`, so an SSH host whose key you haven't accepted yet is rejected instead of trusted automatically. You see this the first time you add a marketplace from a host you've never connected to. Connect once from your own terminal and accept the fingerprint. For GitHub, that is:

```shell
ssh -T git@github.com
```

For another host, use `ssh -T git@<host>`, as the error's hint shows. After that, retry adding the marketplace.